**Standard error as the log destination for self-hosted Claude Managed Agents**

Standard error is the stream that receives the log of a self-hosted Claude Managed Agents server, the deployment in which you run the server, its database, and the sandboxes. When Docker, Kubernetes, or a service manager runs the server, that system collects the log from this stream. One setting adds a second destination:

```
OTEL_LOGS_EXPORTER=otlp
```

With that value, the server also sends its log lines to your OpenTelemetry collector. Those lines can identify people.